**How does Carvana check whether a release broke something? Does an engineer ask Claude Tag each time?**

Nobody has to ask. Carvana's customer verification team wired Claude Tag into the Slack channel where software releases and errors already land, according to Anthropic's case study. Every release is automatically checked against a baseline from the hour before it shipped, with Claude Tag comparing errors, warnings, and log volume. The comparison logic lives as a skill in the team's own repo, alongside the runbooks and the notes for each alert. Knowledge that used to sit with a couple of senior engineers is therefore in version control and gets applied the same way at 3 a.m. as at noon.